Sending and streaming events both need a session ID, so a program can't do either until a session exists, and a session needs an agent to belong to. Working backward gives the order for an async tools client in Claude Managed Agents (beta). The `sesn_` ID passed to `client.beta.sessions.events.send` and `client.beta.sessions.events.stream` in Python comes from a session created with async tools turned on. That session is made for an agent whose `agent_` ID came from `client.beta.agents.create`, the call that also defines the custom tool.